**Add-on code that ignores the tool restrictions**

Leila leads developer tooling at an online retailer. She turned off some built-in tools centrally, then found that an add-on that a colleague loaded was performing actions that her rules never checked.

The add-on can be a Claude Code mod, which runs code as the developer. A developer can install a plugin that contains one, load one with `--plugin-dir`, or have Claude write one. Deny rules, **Disabled built-in tools**, and **Built-in tool policy** from the Enterprise Admin Console don't apply to actions of the mod itself.

To limit this, Leila sets `allowManagedHooksOnly` to `true` in her console JSON:

```json
{ "allowManagedHooksOnly": true }
```

The key reaches further than that one mod. It also stops developers' own hooks, and the hooks and mods in plugins that developers add, including plugins from her organization's **Plugin marketplaces**.